# Worked example: `tool_result` status values in one Claude conversation

A coding agent on the Messages API uses `claude-opus-5-6`, a model that supports async tools (Claude Opus 4.8 and newer do; no separate beta header is needed). Its `tools` array holds two custom tools, `run_tests` and `read_config`, plus the `wait_20261101` wait tool. In one response the model calls both custom tools. The test run takes 4 minutes, and the config read is instant.

**The immediate reply.** The application sends a single message with two `tool_result` blocks:

| Call | `status` | `content` |
| --- | --- | --- |
| `run_tests` | `running` | Tests are still running. Job ID: job-17. |
| `read_config` | omitted | The file's text |

Because `running` is on the first result for `run_tests`, that call is now async. It remains open and accepts more results. The `read_config` answer travels in the same message, as it would in any tool loop. Its block has neither `status` nor `is_error`, which means the call has ended. Writing `status: "completed"` there would say the same thing.

**Four minutes later.** Suppose the model called `wait`, and the application held that call while the tests ran. It now sends a result for `wait` along with a second result for `run_tests`. If the run produced its report, the second result can carry `completed`, closing the call. If the runner crashed, it carries `failed`, which marks the call as ended with an error and is equivalent to `is_error: true`. A `failed` result needs non-empty text as its `content`, such as "job-17 crashed before finishing."

Those three values, `running`, `completed` and `failed`, are the full set. No block may carry both `status` and `is_error`.